SEP-990, the Model Context Protocol (MCP) proposal created on 2025-06-04 for enterprise identity provider (IdP) policy controls in OAuth flows, described how its design had been tested. It pointed to an end-to-end implementation at https://github.com/oktadev/okta-cross-app-access-mcp. It also reported that MCP implementations with some partners were in progress. The proposal is now Final and preserved as a historical record, with authoritative requirements in the current MCP specification.